**Q: How hard can I push the Zoom Video SDK command channel? I need to know about rate, payload size and whether delivery is guaranteed before I design around it.**

The Linux guide in the partner-built Zoom plugin, kept in Anthropic's knowledge-work-plugins repository, lists four limits for the command channel, which carries custom messages between session participants:

| Limit | Value |
|---|---|
| Max message rate | 60 messages/second |
| Max message size | ~1KB recommended |
| Reliability | Best effort (not guaranteed) |
| Scope | Same session only |

The size figure is stated as a recommendation of roughly 1KB, while the rate is given as a maximum of 60 messages per second. Best-effort reliability means a command may not arrive, so a design shouldn't assume that every message is delivered. Commands also stay inside the session they were sent in.